Every member of Tomasz's five-person product group chats with an AI assistant privately and then pastes the answers into the team channel. What he wants instead is one agent that the whole group works with together. Claude Academy calls this a multiplayer agent, and configuring one is an early step in its checklist for starting a human-agent team. There are lots of ways to set one up, and the two most common are Claude Tag and the Claude Managed Agents API. Tomasz can begin by looking at those two options. If he ends up building the agent himself, the Claude Academy tutorial "What is Claude Managed Agents?" gives a four-minute look at how Claude can run an agent with its own tools and memory.